poppler-utils is listed under the GPL-2 License in the PDF skill's REFERENCE.md, the advanced PDF processing reference in the research-agent demo of anthropics/claude-agent-sdk-demos. No other tool in that license list has a GPL entry. The list covers eight tools in total: pypdf, pdfplumber, pypdfium2, reportlab, poppler-utils, qpdf, pdf-lib and pdfjs-dist.